**Worked example: mapping a Java service's components to Anthropic SDK packages**

Consider a Java service with four components that use the Claude API through the Anthropic Java SDK, with no beta features. One holds the client, one assembles message content, one submits work to the Batch API, and one handles streamed responses and JSON values. Each component needs a different part of the SDK.

The **client holder** uses the `client` packages. `AnthropicClient` and `AnthropicOkHttpClient` are found under `com.anthropic.client` and `com.anthropic.client.okhttp`.

```java
import com.anthropic.client.AnthropicClient;
import com.anthropic.client.okhttp.AnthropicOkHttpClient;
```

The **content builder** works with blocks, the pieces that make up message content. All the non-beta block types share `com.anthropic.models.messages`, and so does `CacheControlEphemeral`, the type that marks a block for caching.

```java
import com.anthropic.models.messages.CacheControlEphemeral;
import com.anthropic.models.messages.ContentBlockParam;
import com.anthropic.models.messages.TextBlockParam;
import com.anthropic.models.messages.ToolResultBlockParam;
import com.anthropic.models.messages.ToolUseBlockParam;
```

The **batch submitter** goes one package deeper, since Batch API classes are grouped in `com.anthropic.models.messages.batches`.

```java
import com.anthropic.models.messages.batches.BatchCreateParams;
import com.anthropic.models.messages.batches.BatchResultsParams;
import com.anthropic.models.messages.batches.MessageBatch;
import com.anthropic.models.messages.batches.MessageBatchIndividualResponse;
```

The **stream and JSON handler** imports from the core packages. `com.anthropic.core` contains `JsonValue`, `JsonField` and `JsonSchemaLocalValidation`, whereas `StreamResponse` has `http` in its path.

```java
import com.anthropic.core.JsonField;
import com.anthropic.core.JsonSchemaLocalValidation;
import com.anthropic.core.JsonValue;
import com.anthropic.core.http.StreamResponse;
```

Across the four components, the service touches three branches below `com.anthropic`: `client` for the client types, `models.messages` for content blocks and batches, and `core` for JSON and stream types.